Every backend developer on Oluwaseun's team already has AWS CLI v2 and an `~/.aws/config` file pushed by IT. He wants Claude Desktop to reuse that setup for Amazon Bedrock and avoid a second kind of credential.

Named profile authentication in Claude Desktop on 3P, the third-party inference deployment, is made for developers who already use the AWS CLI. In the **Bedrock credentials** card of the in-app configuration window, he sets **Credential kind** to **Cloud vendor profile**, enters the **AWS region** (for example `us-west-2`), and types the profile's name, such as `claude-desktop`, into **AWS profile name**.

The remaining visible fields depend on the fleet. **AWS config directory** is filled in only if the directory is not `~/.aws`, so Oluwaseun leaves it empty. **AWS CLI path**, **Bedrock base URL** and **Bedrock service tier** are optional. The bearer token and SSO fields are hidden.